# Code review: a Python handler for Managed Agents session errors

This Python function handles `session.error` events that were parsed from the JSON response of the Claude API's beta List Events endpoint, `GET /v1/sessions/{session_id}/events`.

```python
def next_step(event):
    error = event["error"]
    if error["type"] == "model_overloaded_error":
        return "send_new_prompt"
    if error["type"] == "model_rate_limited_error":
        return "send_new_prompt"
    raise ValueError("unhandled error type")
```

**Comment 1: two types out of 20.** The `error` object on a Claude Managed Agents `session.error` event is one of 20 variants, and this code raises on all but two. The variants include `unknown_error`, a fallback for unknown or unexpected errors. A client that meets a new error code it doesn't recognize can match on `retry_status` and `message` alone.

**Comment 2: `retry_status` is ignored.** Variants like `unknown_error` and `model_overloaded_error` carry a `retry_status` next to `type` and `message`, and it states what the client should do next. With `retrying`, the server is already retrying on its own and the client should wait. The same error type may arrive again as `retrying` and then a single time as `exhausted` once the retry budget is spent.

**Comment 3: no path for a dying session.** A status of `terminal` means the session will transition to `terminated`.

Suggested revision:

```python
def next_step(event):
    error = event["error"]
    print(error["type"], error["message"])
    status = error["retry_status"]["type"]
    if status == "retrying":
        return "wait"
    if status == "exhausted":
        return "may_send_new_prompt"
    if status == "terminal":
        return "session_ending"
```

The caller should treat `may_send_new_prompt` with care when the session has `async_tools` enabled, because a prompt sent before the session goes idle can end open tool calls.